# Decision guide: which Claude Code goal message needs action from you?

While Claude works toward a condition set with `/goal`, Claude Code prints messages when the run ends or is interrupted. The opening words tell you whether to wait, prompt, or set the goal again.

**`Goal ended by its own stop rule`: read, then set it again if needed.** The goal reached a limit or exit in its condition, such as `or stop after 20 turns`. The work may be unfinished. The reason under the message shows what's left, and setting the goal again with a new limit has Claude continue.

**`Goal cleared after an unrecoverable error`: fix, then set it again.** The warning names the cause and ends with `Run /goal again to continue`. If it shows `(disk full)`, Claude Code manages its own credentials and lacked the space to renew your claude.ai login. Free space on the disk holding the Claude Code config directory, then run `/goal <condition>`.

The next two notices appear in interactive sessions on Claude Code v2.1.269 or later, and the goal stays set in both.

**`Goal still active`: wait.** The failure tends to clear by itself, like an overloaded server or a dropped connection. The notice shows the wait before the next attempt. After three automatic retries, the goal pauses.

**`Goal paused`: check the named cause.** Retrying would only repeat the failure, as with an API rate limit, a claude.ai usage limit, or a hook that ended the turn. A session that is waiting to continue automatically when a usage limit resets resumes the goal at that point.

In either state, sending a message starts the next turn immediately. Setting `CLAUDE_CODE_GOAL_CHECKIN_MINUTES` to `0` disables automatic retries, and check-ins along with them.